**Sample-derived guidance on ports, auth, ngrok and OAuth install**

Gotchas around ngrok and the OAuth install step, auth patterns that differ from module to module, and the segregation of ports and mapping of webhook endpoints in multi-module apps were all drawn from Zoom's Rivet samples. Validation of those repositories surfaced them as useful additions, and they were incorporated into the Rivet SDK skill of the partner-built Zoom plugin for Claude.